**Create, get and list: comparing Vapi MCP tools by verb**

Vapi MCP, a Claude marketplace connector, lets users build, test and manage Vapi voice AI agents from Claude. Claude acts inside the user's Vapi account, and the user's part is to describe the result they want. Nearly every tool named on its listing begins with one of three verbs, and two areas of the connector, simulations and phone numbers, use those verbs differently.

**Simulations.** This area serves testing an agent before it goes live, and all three verbs appear.

- The create tools are `create_simulation`, `create_simulation_personality`, `create_simulation_scenario` and `create_simulation_suite`.
- The get tools are `get_simulation_run` and `get_simulation_run_item`.
- The list tools are `list_simulations`, `list_simulation_personalities`, `list_simulation_runs`, `list_simulation_scenarios` and `list_simulation_suites`.

**Phone numbers.** The two tools named for this area are `get_phone_number` and `list_phone_numbers`. The listing describes the capability in terms of viewing: "see your numbers and which agent each one routes to."

**The contrast.** In the simulation area Claude makes new things, runs them against an agent and reviews the results, and four of the eleven named simulation tools begin with "create." In the phone number area the described task is to see numbers and their routing, and the two named tools begin with "get" and "list."

Assistants, the agents that Claude creates and updates, have one named tool for each verb: `create_assistant`, `get_assistant` and `list_assistants`. Calls follow the same pattern with `create_call`, `get_call` and `list_calls`.